A real-estate listing generator starts each job with five opening messages. One day the fourth is malformed and the request fails. The developer wonders whether the agent has begun acting on the first three, and whether retrying would leave a duplicate session behind.

Neither happens in Claude Managed Agents. The `initial_events` array, which carries events sent at session creation, is validated on an all-or-nothing basis. A single failing event causes the entire create request to be rejected, and no session comes into existence. After such a validation failure there is no partial conversation to inspect or remove.

The listing generator should correct the bad event and resend the complete list in a new create call. Each event must be a `user.message` or `user.define_outcome` and must satisfy the same content rules as the send-events endpoint.